Conversations with a farm-management assistant wander. A grower checks the irrigation schedule, then asks about grain inventory, then wants an equipment service log. The team can't predict which tools a session will need, yet it wants cache hits from the first turn to the last.

On the Claude API, prompt caching and `defer_loading` combine to do this:

1. Keep a small set of tools always loaded, and cache them with `"cache_control": {"type": "ephemeral"}`.
2. Mark the remaining tools with `defer_loading`, which keeps them out of the system-prompt prefix.
3. Let the model discover additional tools as needed through tool search.

Each discovered definition arrives inline as a `tool_reference` block in the conversation history. Because the cached prefix never changes, the session keeps the same cache hit across every turn while its usable tools grow.